`type` and `display` are two keys that Anthropic's inventory agent sets in the Claude API's `thinking` parameter, and they do different jobs. Giving `type` the value `"adaptive"` selects adaptive thinking. Giving `display` the value `"summarized"` puts text into the thinking blocks, and a Python program reads that text from `block.thinking`. The agent sends both values to `claude-opus-5-6` on each request.

```python
thinking={"type": "adaptive", "display": "summarized"}
```

```python
print(f"[thinking] {block.thinking}")
```